A colleague told Priyanka, a graduate student writing simulation software, that she could get her pull requests reviewed by several agents at once. She already uses Claude Code and asks what she has to install to get that feature.

According to the README of Anthropic's Code Review Plugin, the plugin is included in the Claude Code repository, and its command is automatically available when using Claude Code. That command is `/code-review`, which runs an automated review of a pull request with multiple specialized agents. On the README's account, then, Priyanka can go to her pull request branch and type:

```bash
/code-review
```

Availability of the command is separate from what it needs in order to run. The plugin still requires a Git repository with GitHub integration and the GitHub CLI (`gh`) installed and authenticated.